An admin who wants to hold the unified Claude experience, where chat and Cowork are a single Claude, to Sonnet and Haiku models has a dedicated setting for it on Claude Enterprise. The setting helps manage usage, since agentic work can take more tokens than a quick chat depending on the task. Anthropic calls it Efficient mode and launched it in October 2026.